**Deal Desk**

"Deal Desk" is an Anthropic Code with Claude workshop stored in `production-ready-agent/` of the GitHub repository `anthropics/cwc-workshops`. It is a chat-first UI over a multi-agent M&A (mergers and acquisitions) research team on Claude Managed Agents. A coordinator delegates to four parallel research sub-agents, reads prior-deal lessons from a memory store, reaches Linear via MCP (Model Context Protocol), and emits a graded investment thesis. Meanwhile the UI streams every event and gated tool call.